**Pitfalls for a Console engineer starting on Claude Enterprise analytics**

Habits formed on a Claude Console organization mislead in four places when the same engineer queries the beta Usage and Cost Analytics API (`/v1/organizations/analytics/usage` and `/cost`) for a Claude Enterprise organization.

*The credential is different.* Console uses an Admin API key or an `org:admin` OAuth token. Claude Enterprise uses a key with the `read:analytics` scope. (Claude Platform on AWS is different again: IAM actions `ListAccountUsage` and `ListAccountCost`, with each request limited to the workspaces in its endpoint's region.)

*Three filters go quiet.* Any filter the API offers works on both endpoints. On Claude Enterprise, though, filtering by `api_key_id`, `workspace_id` or `service_tier` matches no rows, and the response carries no error. A query template copied from Console will look like it found no activity.

*Silence has other sources.* A mistyped `models[]` value or an unrecognized ID also matches nothing without complaint, in any organization. If `data` is empty and `data_refreshed_at` is `null`, no data has landed yet for any part of the requested range.

*"Legacy" doesn't mean "longer history".* On Console, the legacy Admin API reports reach back without a date floor. The legacy Claude Enterprise reports do not. `usage_report`, `cost_report`, `user_usage_report` and `user_cost_report`, all under `/v1/organizations/analytics/`, start no earlier than 2026-01-01, look back 456 days and run 4 to 24 hours late, exactly like the newer endpoints. Falling back to them gains neither 2025 data nor a same-day view.